Searching her inbox for an agreement to sign, the operations lead at a grant-writing service finds only an older no-retention contract with Anthropic. She needs the version that covers her clients' traffic.

Terms for offering zero data retention (ZDR) to end customers are listed under **Platform Zero Data Retention terms** in Anthropic's Verification Portal, at https://portal.anthropic.com/programs/platform-terms. An organization on Claude Platform on AWS or Claude Models on Google Cloud (Anthropic managed) opens the portal from the Claude Console.

Because her company accepted ZDR terms earlier, she first asks her account team whether new ones are needed. Should the portal show no terms, she puts three questions to the account team: whether the company can offer ZDR, which terms apply, and how to accept them. A company without an account team asks the Anthropic sales team at https://claude.com/contact-sales.